The `anthropic-messages` gateway format lets a self-hosted Claude Managed Agents server with `inference.provider` set to `gateway` send Claude API requests to a model gateway you run. Give `url` the entire address of the gateway's Messages route, and leave `{model}` out of it. The `model_map` values can be the gateway's own model IDs:

```yaml
inference:
  gateway:
    url: "https://llm-gateway.example.com/v1/messages"
    format: anthropic-messages
    model_map:
      claude-opus-5-6: "corp-claude-opus"
      claude-sonnet-5: "corp-claude-sonnet"
```